**Q: Commented "@claude review" on a PR, nothing happened. Why?**

Check the conditions that Code Review for Claude Code requires for a comment to trigger a review:

- It must be a top-level PR comment, not an inline comment on a diff line.
- `@claude review` must come at the start of the comment.
- You need write access to the repository.
- The PR must be open and not a draft.

If all four are met, a review may already be running. In that case your request is queued until the in-progress review completes. Code Review is available on Team and Enterprise plans and not for organizations with zero data retention enabled.